Get Artifact Activity, the Claude API's beta endpoint at `GET /v1/organizations/analytics/artifacts`, does not serve real-time numbers. Its data is typically available with a 1-day lag, though the lag varies by query. Figures for a day may also be revised by a few percent over the following days. When the `date` parameter names a day that is too recent, the endpoint returns an error, and that error names the latest available day.